**`client.Beta.Environments.Get` and `Update` in the Anthropic Go SDK**

`client.Beta.Environments.Get` retrieves one environment with GET /v1/environments/{environment_id}. `client.Beta.Environments.Update` targets that same path but uses the POST verb. These two beta methods of the Anthropic Go SDK both take the environment's ID as a string after the context, and both return `*anthropic.BetaEnvironment` with an `error`. They differ in their last argument, as the signatures show.

```go
client.Beta.Environments.Get(ctx context.Context, environmentID string, query anthropic.BetaEnvironmentGetParams) (*anthropic.BetaEnvironment, error)
client.Beta.Environments.Update(ctx context.Context, environmentID string, params anthropic.BetaEnvironmentUpdateParams) (*anthropic.BetaEnvironment, error)
```